**Q: When I turn on fast mode in Claude Tag, is the confirmation private, and what does it say?**

It's visible to others: Claude confirms `@Claude !fast` with a reply that everyone in the Slack conversation can see. The wording reflects where you sent the command. In a thread it says "thread", and at a channel's top level it says "channel" in that place.

Fast mode runs on Opus models, so the command may move the session from a model such as Sonnet to Opus. When Claude switches the model, the reply names the new one, as in this example:

```text
Fast mode is on for this thread. Switched to claude-opus-5-5, since the previous model has no fast mode.
```